Claude can drive an event program end-to-end in RSVPify, according to RSVPify's listing in the Claude marketplace, and the reason given is coverage of actions. Whatever the assistant built into the RSVPify app can do is also reachable through the RSVPify connector for Claude, the listing claims. That built-in assistant is named Cue.